Jobs submitted to a cluster beyond the available GPUs or the quota do not run sooner: they sit in the queue as `Pending`, and their deadlines keep running down. Up to that ceiling, on a cluster or a multi-GPU machine, background runs can proceed together because the steps are independent. One might launch separate candidate batches, or apply several structure predictors to one batch. Both the allowance and the warning come from the parallelism guidance in the Binder Gauntlet step catalogue, the miniprotein binder design workflow in the anthropics/life-sciences GitHub repository.